**Q: Do I have to touch the cluster that's already running when I bring a new one onto our Claude Enterprise MCP tunnel? I'd love to leave it alone.**

That depends on the replica counts you choose. All installs of a tunnel may total at most three tunnel clients, and each Helm pod is one. The chart's `gateway.replicaCount` is 2 by default, so two clusters on the default come to four, which is over the limit.

Decide the count for every cluster before you deploy the new one. If the existing cluster stays at 2 and is the only other install, the new cluster gets 1 and the old one is untouched. If you want the new cluster to run 2, lower the existing cluster to 1 and apply that change there. Any existing cluster whose count changes needs the change applied.